Dmitri, a freelance developer building a meeting tool for a language school, wrote only the event handlers he cared about. The compiler now refuses to create his listener object and calls the class abstract.

According to the zoom-meeting-sdk-windows skill, from the partner-built Zoom plugin in Anthropic's knowledge-work-plugins repository, all virtual methods of a Zoom Meeting SDK for Windows interface must be implemented. That rule includes the WIN32-conditional methods, the ones declared under a WIN32 condition in the headers. Implementing just the useful handlers is not enough.

The skill sends the "Abstract class error" problem to its Interface Methods reference, `references/interface-methods.md`, which covers the required virtual methods. Dmitri can check his listener class against that reference, add each method he skipped, WIN32-conditional ones included, and rebuild.